# How the Claude API confirms that a Claude Tag Bundle was detached

HTTP 200 and a small JSON body with three fields tell a caller that a Claude Tag Bundle has come off its Slack channel or workspace. A sample of that body is:

```json
{"id": "id", "bundle_target_id": "bundle_target_id", "type": "bundle_target_deleted"}
```

This confirmation is the success response of the beta Detach Bundle endpoint, and its object type is named `BetaClaudeTagDeletedBundleTarget`.